`client.organization.workspaces.members.remove` takes a member out of a Claude Platform workspace through the Admin API. In the Anthropic Python SDK it accepts the user ID as the positional argument and `workspace_id` as a keyword, and it needs Admin API credentials. The returned object carries the removed member's `user_id`. Organization admins and billing members cannot be removed from workspaces while they hold those organization roles.

```python
import anthropic

client = anthropic.Anthropic()

removed_member = client.organization.workspaces.members.remove(
    "user_01WxYzAbCdEfGhJkMnPqRsTu",
    workspace_id="wrkspc_01JwQvzr7rXLA5AGx3HKfFUJ",
)
print(f"user_id: {removed_member.user_id}")
```